**Handling unknown values when reading permission outcomes**

Code that branches on how a tool call was checked in a Claude Managed Agents session should keep working when a value it has never seen arrives. In this beta product, two places need that tolerance. One is the `type` inside a tool-use event's `evaluation` object, which identifies the policy behind the outcome. The other is the `reason_code` that the `auto` policy records when the server denies a call or pauses it for approval. Give each branch a fallback case for unfamiliar values.